Priya runs a small physiotherapy practice whose appointments, client records and automated phone calls all live in Zeeg. She already uses Claude for other work and wonders whether she can handle those three areas from the same conversation.

The Zeeg plugin, listed in the Claude marketplace, is made for this. It lets users work with their Zeeg scheduling, their CRM (the store of records about people and companies) and their AI phone agents from Claude. The listing names three kinds of work: booking and moving meetings, keeping CRM records clean, and reviewing and tuning voice agents.

To get it, Priya opens the Zeeg page in the Claude marketplace at claude.com/marketplace/plugins/zeeg and selects "Add to Claude". She can then ask Claude to move an appointment, tidy a client record or review her phone agent's calls.